# Design note: automatic model switching in Claude Desktop on 3P

Claude Desktop on third-party (3P) 20.10192.0 or later can move work to another model in the configured model list without asking the user. Two triggers exist, and they differ in scope and in how the replacement is chosen.

## Trigger 1: the model is overloaded or fails

This covers four provider responses: the model is overloaded, a server error occurs, the model doesn't exist, or the model isn't allowed.

**Scope.** Switching applies to runs of scheduled tasks, to project chats, and to the other chats and tasks of a project that has a project chat. Every other chat, task, and Code session stays on its model.

**Selection.** The app takes up to two other Opus models and one Sonnet model from the list. Entries marked with `isFamilyDefault` come first, followed by the newest models. A model is skipped if its context window is smaller than the one the work uses.

## Trigger 2: the model has left the list

**Scope.** Chats, tasks, scheduled tasks, projects, and Code sessions are all covered.

**Selection.** The work moves to a model in the same family, such as Opus, at the same or a newer version. The `isFamilyDefault` entry wins, and otherwise the newest one does. The default model takes over when the list has no such model or when `alwaysStartWithDefaultModel`, the setting that starts all new work on the default model, is `true`.

**Exception.** From version 20.24353.0, a project chat's thread first tries the model saved in the project's settings, even with `alwaysStartWithDefaultModel` set to `true`.

**Reversal.** A scheduled task goes back to its own model when the administrator lists that model again.